If Anthropic rejects the certificate that the proxy of a Claude Enterprise MCP tunnel presents, the proxy's log shows the same failure again with every request. A reconnect can produce that message once, and that lone occurrence is expected. Only the repeating form needs a fix. The text to search for in either case is `tls handshake failed`.